To look for errors or warnings while trying a Claude Code slash command by hand, a developer launches the session with `claude --debug` and follows the log:

```bash
tail -f ~/.claude/debug-logs/latest
```

Between launching and reading the log, the developer finds the command in `/help`, runs it bare as `/my-command`, and runs it again with valid arguments as `/my-command arg1 arg2`. This sequence is the Level 3 manual invocation procedure in testing-strategies.md, from the command-development skill in Anthropic's plugin-dev plugin.